**Three read-only questions about stored files**

A developer reading from the Claude Files API is asking one of three things. "Which files exist?" is answered by `GET /v1/files`, known as ListFiles. "What is the metadata of this file?" is answered by `GET /v1/files/{file_id}`, known as GetFile. "What is inside it?" is answered by `GET /v1/files/{file_id}/content`, known as DownloadFile. Those are the API's only `GET` endpoints, and each can be called without `anthropic-beta` because the Files API is not in beta.